**Timeline: Code Mode in Claude Code**

Anthropic's changelog entry for Code Mode carries two dates, and each is tied to a minimum Claude Code version.

**November 12, 2026: the beta announcement.** Anthropic introduced Code Mode as an experimental opt-in. On Claude Opus 5.5, Claude Sonnet 5.5, Claude Haiku 5.5, or Claude Fable 5.2, the feature lets Claude write JavaScript that calls a user's tools, MCP tools included, and read back only what it needs. The entry states that Code Mode is off by default and that any release may change or remove it. Trying it takes one setting:

```
CLAUDE_CODE_EXPERIMENTAL_CODE_MODE=1
```

With that value set, the user runs `claude` on version 2.1.323 or later. For the remaining requirements, the entry points readers to the Code Mode docs.

**December 10: the cloud provider update.** Anthropic added a note to the November 12, 2026 entry saying that Code Mode now also works through cloud providers. The examples it names are Amazon Bedrock, Google Cloud's Agent Platform, and Microsoft Foundry. This route has a higher version floor, 2.1.331 or later, and the note refers readers to the requirements for more details.

The two version numbers answer different questions: 2.1.323 is the minimum given for trying Code Mode, and 2.1.331 is the minimum for using it through cloud providers.